**From measured token spend to a first budget**

Once per-task token totals have been collected for a Claude agent loop, the figure to pick out is the 99th percentile. It serves as a starting point and not a final answer: apply it, watch what changes in the way Claude works, and then tune in either direction. The number goes into the `total` field of `task_budget` inside `output_config`, the advisory whole-loop token allowance that is in beta on the Messages API for supported models and requires the `task-budgets-2026-03-13` header.